An IT coordinator notices a batch of new claude.ai artifacts that mirror her organization's Claude Design projects. She wants to learn whether a member launched a bulk move and which kinds of projects it covered.

The Claude Compliance API lists such activity at `GET /v1/compliance/activities`. When a member starts a migration run that publishes Claude Design projects as claude.ai artifacts, the feed records `design_systems_migration_started`, and its `project_types` field lists the types of project the run publishes.

A second type applies to HIPAA organizations. `design_project_statement_accepted` records that a member at such an organization chose to move Claude Design projects to claude.ai artifacts after being shown a statement about the move. Both can be requested together:

```http
GET /v1/compliance/activities?activity_types[]=design_systems_migration_started&activity_types[]=design_project_statement_accepted
```